**`ANTHROPIC_API_KEY` and authentication errors**

`ANTHROPIC_API_KEY` is the environment variable that holds the API key for a Claude Agent SDK agent in Python or TypeScript. It has to be set in the shell where the agent runs, and it is the thing to check when an authentication error such as `Not logged in` or `Invalid API key` appears. The SDK doesn't load `.env` files automatically.

```bash
# macOS / Linux
export ANTHROPIC_API_KEY=your-api-key
```

```powershell
# Windows (PowerShell)
$env:ANTHROPIC_API_KEY = "your-api-key"
```